**The Report Structure of the /review-contract Skill**

Anthropic's Legal Productivity Plugin, published in the anthropics/knowledge-work-plugins repository on GitHub, includes a skill called /review-contract. It reviews a contract against a playbook, which is an organization's record of its standard positions, acceptable ranges and escalation triggers. The skill prescribes a report of five sections in a fixed order: Contract Review Summary, Key Findings, Clause-by-Clause Analysis, Negotiation Strategy and Next Steps.

The Contract Review Summary identifies what was reviewed and for whom. It names the document, the parties and their roles, the side that the user is on (vendor, customer and so on), and the deadline if one was provided. Its last field, Review Basis, records whether the contract was measured against the organization's Playbook or against Generic Standards.

Key Findings comes second and lists the top 3-5 issues, each with a severity flag.

The third section, Clause-by-Clause Analysis, repeats one block for each major clause. The block's heading pairs the clause category with a label of GREEN, YELLOW or RED. YELLOW marks a term outside the standard position but within a negotiable range. RED marks a term that falls outside the acceptable range, triggers a defined escalation criterion or poses material risk. Each block states what the contract says, the playbook position, the deviation between the two and the business impact. A redline suggestion, meaning specific alternative contract language, is added only when the clause is YELLOW or RED.

The final two sections turn to action. Negotiation Strategy sets out the recommended approach, the priorities and the concession candidates. Next Steps closes the report with specific actions to take.